**Q: Someone on my team forwarded me what they called an error from Claude Tag in Slack: "This channel is open to more than one Slack workspace, so Claude uses your organization's default settings here, not workspace- or channel-specific ones." What broke?**

Nothing is broken. That text is a notice, not a refusal: Claude Tag posts it in the thread and then goes on to answer the request. It appears when the channel is shared across more than one Slack workspace and all of those workspaces belong to your Claude organization. It can also appear in a channel shared with a workspace that isn't paired to any Claude organization. The notice tells people that Claude is working under the organization's defaults there.